After a memory is removed successfully from a memory store, the Claude API answers with status 200 and a short JSON confirmation. It reports `type` as `"memory_deleted"`, gives the removed memory's `mem_...` ID in `memory_id`, and repeats that ID in the deprecated `id` field. This body, returned by the beta Delete a Memory endpoint, is a `BetaManagedAgentsDeletedMemory` object. With placeholder values it looks like this:

```json
{
  "id": "id",
  "memory_id": "memory_id",
  "type": "memory_deleted"
}
```